# Which beta value to send: a guide for the Anthropic TypeScript SDK

A beta value opts a request into a Claude API feature that is still in beta. Releases 1.21.0 through 1.25.0 of the Anthropic TypeScript SDK introduced two such values and stopped sending others. The right choice depends on the feature.

**Continuing a response that stopped at a limit.** Send `resumption-2026-10-08` and enable `resumption`. Version 1.25.0 (2026-12-22) added this along with server timeouts, where `server_timeout_minutes` determines how long the server works on a request.

**Receiving images from MCP (Model Context Protocol) tools.** Send `mcp-client-2026-11-21`, which replaces the earlier MCP beta headers. Support arrived in 1.23.0 (2026-12-18). The beta types changed with it: an item of `mcp_tool_result` content may be a text block or an image block, so code written for text alone has to inspect the type of every item.

**Working with plugins or plugin marketplaces.** The `ce-plugins-2026-09-01` header is no longer needed by the API. Version 1.21.0 (2026-12-14) added support outside beta, and the beta plugins methods stopped sending that header. Callers who stay on the beta methods should note that writing a plugin's installation setting is done with `update`, formerly `set`.

**Managing telemetry destinations.** Version 1.22.0 (2026-12-16) added support outside beta. The beta resource no longer sends a beta value by default, its deprecated fields were removed, and its fields match those of the generally available API.